A startup making a meeting recap tool set every request to the highest available setting, assuming that it was the safe default, and now its token usage is far above plan. The setting is effort on the Claude API, which controls how many tokens Claude spends on a response, and its top level, `max`, costs much more than the others.

In Anthropic's three-run test on Claude Opus 5.5, `max` used about 5–10 times the output tokens of `xhigh`, the level just below it: 3,352–6,835 against 655–722. That test used one short-recommendation prompt, and counts depend on the prompt and model.

The `max` level belongs only where a gain has been measured. The team should run real transcripts with `output_config={"effort": "xhigh"}` and `output_config={"effort": "max"}` in Python, read the recaps, and keep `max` only on routes where it does better.